**What "client-side fallback" means in the Claude SDKs**

Client-side fallback is beta SDK middleware that resends a request ending in `stop_reason: "refusal"` to models from a fallback list. It supports claude-fable-5-2, claude-mythos-5-2, claude-fable-5-1, claude-mythos-5-1, claude-fable-5, claude-mythos-5, claude-opus-5-6, claude-opus-5-5, claude-opus-5, claude-sonnet-5-6, claude-sonnet-5-5 and claude-haiku-5-5. Its status is beta on every platform that offers it: the Claude API, Amazon Bedrock (bedrock-runtime included), Claude Platform on AWS, Claude Models on Google Cloud (both Anthropic managed and Google managed) and Microsoft Foundry.